**The `/lbo` command in Anthropic's financial-analysis plugin**

A leveraged buyout, abbreviated LBO, is the kind of transaction that the `/lbo` slash command models. The command belongs to the financial-analysis vertical plugin in Anthropic's GitHub repository anthropics/financial-services, a collection titled "Claude for Financial Services" that holds reference agents, skills and data connectors for investment banking, equity research, private equity and wealth management. In that repository, vertical plugins bundle skills, slash commands and data connectors by financial-services vertical.

The definition of `/lbo` lives at `plugins/vertical-plugins/financial-analysis/commands/lbo.md`. Its front matter gives the description "Build an LBO model for a PE acquisition", where PE stands for private equity. The body of the file is short. Its first instruction tells Claude to load the `lbo-model` skill and then build a leveraged buyout model for whichever company or deal has been specified. The command file itself lists no modeling steps; it names the skill and the task.

The repository's README attaches a warning to everything in it. Nothing there constitutes investment, legal, tax or accounting advice. The agents draft analyst work product, such as models and memos, for review by a qualified professional, and every output is staged for human sign-off. Users are responsible for verifying outputs and for complying with the laws and regulations that apply to their firm.